**Okay, my Mac app has joined the Zoom Video SDK session and my video is going. What is it supposed to be doing from here until the user leaves?**

During that stretch the app handles updates about remote participants and media, along with the view lifecycle. That is how the Zoom plugin for Claude, a partner-built plugin in Anthropic's knowledge-work-plugins repository, describes step 5 of its macOS operational sequence: "Handle remote participant/media updates and view lifecycle." Its flowchart labels the matching stage "Process participant and media events" and places it between starting camera/mic/share and leaving the session.